# When gateway settings become a Claude Desktop session's selected source

Whether a Claude apps gateway's settings are the selected managed settings source for a Claude Desktop session depends on whether the session fetches the gateway policy. Cowork and Chat sessions make no such fetch, so the gateway's block is not selected for either. A Code tab session can fetch the policy and have it selected, as long as the Code tab's conditions are satisfied and the administrator placed the settings in the policy's `code` block.